**Q: I want a little status board for the agents in a Claude Managed Agents session. Which Python SDK call gives me that, and what do I show as each row's name?**

Use `client.beta.sessions.threads.list`, passing the session ID. In Claude Managed Agents (beta), every agent works in its own session thread, and each thread in the list exposes `thread.status` and `thread.agent`:

```python
for thread in client.beta.sessions.threads.list(session.id):
    agent = thread.agent
    label = agent.type if agent.type == "advisor" else agent.name
    print(f"[{label}] {thread.status}")
```

The label line handles two cases. When the agent's `type` is `"advisor"`, the row is labeled with that type; any other agent is labeled with `agent.name`. Expect one row for the primary thread too, because the full list includes it.